One regulated function determines the retention window for all five units at Pluto, the Claude Academy example company deploying Claude Enterprise in a single organization. Payments & Trust needs a shorter window, and Pluto applies that window everywhere. The security review has a named reader, and the Compliance API is turned on. The setting that carries the shorter window is Pluto's organization-wide retention, part of its Visibility decision.